"Claude with Amazon Bedrock" is a course on Claude Academy. It opens with a course introduction and an overview of Claude models. The main parts that follow are working with the API, prompt evaluations, prompt engineering, tool use, Retrieval Augmented Generation (RAG), features of Claude, the Model Context Protocol (MCP) and agents. A final assessment comes after the agents part.